**Linked billing refuses ineligible customers at different moments**

In Linked billing, currently in beta under Claude Platform OAuth, a customer links their Claude organization to your OAuth app so that it can pay for Claude API requests. The timing of a refusal depends on the kind of organization. A subscription-only organization is unable to link your app at all. A cloud marketplace-billed organization meets the refusal at one of two points: during its attempt to link, or on each request that you bill to it. For that second kind, a finished link is no evidence that billing will work.